The text editor tool is enabled in the Anthropic Python SDK by passing its definition to `client.messages.create`. This request gives claude-opus-5-6 the tool and asks it about a file with a syntax error. The optional `max_characters` value, compatible with `text_editor_20250728` and later, controls truncation when viewing large files.

```python
client = anthropic.Anthropic()

response = client.messages.create(
    model="claude-opus-5-6",
    max_tokens=1024,
    tools=[
        {
            "type": "text_editor_20250728",
            "name": "str_replace_based_edit_tool",
            "max_characters": 10000,
        }
    ],
    messages=[
        {
            "role": "user",
            "content": "There's a syntax error in my primes.py file. Can you help me fix it?",
        }
    ],
)

print(response)
```